A developer at a media group is sketching an oversight console with two tabs: one listing who changed what across the organization, and one showing what people actually discussed with Claude. He assumes both tabs will cover the same ground.

The Claude Compliance API has two kinds of coverage. Its Activity Feed, at `/v1/compliance/activities`, surfaces administrative and resource events organization-wide, which suits the first tab. Its content endpoints are narrower and serve only Claude Enterprise data. They cover chats, files, projects, project attachments, and transcripts of local sessions (run on users' machines) and remote sessions (run in the cloud).

The second tab should therefore be labeled as Claude Enterprise content. The console should not expect every event in the feed to have retrievable content behind it, since the feed's organization-wide scope is wider than what the content endpoints serve.